**Getting staff to restart into an installed update**

Dispatchers at a taxi company leave Claude Desktop open for weeks, so an update that is already installed on their machines doesn't take effect. The IT contractor has been walking round asking people to restart the app.

Claude Desktop v3.6556.1 (2026-10-22) added two managed keys for this. `installedUpdateEnforcementEnabled` is a boolean that controls restarting to apply installed updates. `installedUpdateEnforcementHours` is an integer that sets the enforcement window. Those are the names for device management (MDM) by plist or registry. In a local file or bootstrap remote configuration, the two settings sit under `autoUpdate`:

```json
{
  "autoUpdate": {
    "installedUpdateEnforcement": {
      "enabled": true,
      "enforcementHours": "<integer>"
    }
  }
}
```

The contractor replaces the placeholder with a whole number of hours.